Not every change to an Anthropic OpenTelemetry destination advances its last-modified time. New delivery results in `delivery_health` leave it alone, and so does adding one workspace to the destination's list or removing one from it. Two kinds of update do advance it: one that changes the workspace list, and one that sets a header value, which counts even if the header is given the same value it had. This timestamp of the latest configuration or state change is `updated_at` in the Anthropic Terraform provider's `anthropic_beta_telemetry_destination` data source.